**New to Claude Code mods here. I want to check on something once a minute. Can I just put an endless loop with a sleep inside a hook?**

No, a hook is the wrong place for that loop. A hook runs for one event and has a time limit on its own execution time. Work that outlives one event runs on a timer, which you start from a `session.start` hook:

```javascript
on('session.start', async ($, e, next) => {
  $.clock.every(60_000, async () => {
    // your once-a-minute check
  })
  return next(e)
})
```

`$` is the mods API that every hook receives as its first argument, and `$.clock.every` repeats the function at the interval given in milliseconds. The hook starts the timer and returns, while the check keeps running on the timer.